**From "write tests for this module" to a file on disk**

A project has `primes.py` but no tests, and the developer wants Claude to produce `test_primes.py`. No existing text can be replaced or extended, so the job needs a destination and the content for it. The Claude Messages API text editor tool passes them as `path` and `file_text`:

```json
{
  "type": "tool_use",
  "id": "toolu_01A09q90qw90lq917835lq9",
  "name": "str_replace_based_edit_tool",
  "input": {
    "command": "create",
    "path": "test_primes.py",
    "file_text": "import unittest\nimport primes\n..."
  }
}
```

`create` is the command for brand-new files.